**Path and verb for token counting on the Claude API? Adding it to our route list.**

`POST /v1/messages/count_tokens`. The endpoint goes by the name `count_tokens`, and its job is to return accurate token counts against Claude models.

Note two properties next to the route. First, counts are model-specific, so each request should carry the model ID that will be used for inference, such as `claude-opus-5-6`. Second, the endpoint is stateless, so every call is counted on its own.

The same operation is available through Anthropic's tooling: `client.messages.count_tokens` in the Python SDK, `client.messages.countTokens` in the TypeScript SDK, and `ant messages count-tokens` in the `ant` CLI. In each case the number you want is `input_tokens`.